**The order of the MCP tunnel certificate options**

The certificate options for a Claude Enterprise MCP tunnel form a ranked list: first **Your own server certificate**, second **Your own CA**, third **Setup token**. Go down the list and stop at the first one that fits. Options one and two together are called "your own certificates." With either of them, the Owner (an Owner or Primary Owner in claude.ai) skips creating a setup token, so the engineer lets the Owner know whether one is needed.